Late in a shift, a case reviewer at a Medicaid plan finishes a request and wants to find the letter for the provider, check how long the review took, and move on to the next case.

The Decision & Notification subskill of the Prior Authorization Review Skill, a Claude Code skill in Anthropic's anthropics/healthcare repository, produces two files. The final decision record is `waypoints/decision.json`, and the provider letter is `outputs/notification_letter.txt` or `.pdf`. The closing summary lists both files and reports three review metrics: turnaround time, review type and confidence level.

Claude is then told to ask: "Would you like to: 1) View decision letter, 2) Start new PA review, 3) Exit". PA stands for prior authorization. The reviewer can pick the first choice to read the letter, the second to begin her next request, or the third to leave.